A developer is compiling an internal reference sheet on the services behind his company's podcast-editing tool. One column records which agreements cover each service, and he wonders whether some parts of the agent product might be covered even if others are not.

For Claude Managed Agents, the beta harness that runs Claude in managed infrastructure, one entry serves throughout: not eligible for HIPAA. The product does not currently qualify for HIPAA Business Associate Agreement (BAA) coverage, and that status applies to all Managed Agents sub-features. The reason is its stateful design: sessions keep conversation history, sandbox state and outputs server-side. A related condition belongs on the same row. Using Managed Agents with cloud or self-hosted sandboxes requires an organization that does not have HIPAA readiness enabled.